**Giving a Managed Agents run access to stored memory**

Giving a Claude Managed Agents session access to stored memory has to be decided before the session exists, because the attachment cannot be added later. The request that creates the session must already list the store among its resources, along with the store's id, the access level and any instructions:

```json
"resources":[{"type":"memory_store","memory_store_id":"memstore_...","access":"read_write","instructions":"..."}]
```

This creation-time-only entry is the `memory_store` resource.